Two deliberate break-in attempts are on the test plan for a telescope-scheduling tool at an observatory: a stranger agent, and the approved agent asking for too much. The developer needs to know where a correct refusal shows up.

For workload authorization grants (beta, self-hosted Claude Managed Agents), which get each agent an OAuth token through a `wag` vault credential, the evidence is in the servers' logs, found by session ID.

| Test session | `cause` | `answer` |
|---|---|---|
| Agent unknown to the authorization server, same MCP entry and vault | `grant_refused` | `invalid_grant` |
| Allowed agent, test vault whose credential adds only an existing scope the agent can't have | `grant_refused` | `invalid_scope` |

The scope test has one alternative: without that log result, it passes only if the administrator confirms that the token was issued without that scope. After a failure, the developer fixes the cause, waits 5 minutes, and reruns all grant tests in new sessions.